**Q: Claude got used in a group DM and now it's in our Claude Tag list. I'd like to change its settings or delete the entry. Options?**

Neither is possible through the Claude Tag API (beta, Claude Enterprise organizations only). For a group direct message that's already set up, these requests return `400`:

- Sending settings, in a setup request or an update
- Attaching a Claude Tag Bundle
- Removing it

Beyond reading it, two requests succeed. A setup request with no settings object returns `200`, just as a read does. You can also detach a Bundle that a person attached. If a cleanup script hits the removal `400`, which has no `error_code`, skip the entry.